Three addresses mark the path of a newcomer who wants to program against Claude. An account is needed at `https://platform.claude.com/`, the Claude Console. An optional first experiment happens in the browser at `platform.claude.com/playground`. With an account and a way to authenticate, code can then send requests to `https://api.anthropic.com` to use Claude models or Claude Managed Agents. The RESTful service at that last address is the Claude API.